A backend engineer has been fixing bugs in the Model Context Protocol (MCP) project for a while and assumes that bigger roles go to whoever a maintainer happens to notice. She has started waiting quietly for someone to tap her on the shoulder.

MCP's answer is the contributor ladder in SEP-2148, a Process SEP created 2026-01-15 with Final status. The ladder defines roles and advancement criteria from first-time contributor through Core Maintainer. Its reasoning is that informal advancement produces inconsistency and opacity. A formal ladder tells every party what is expected, supplies shared words for talking about advancement, and makes advancement decisions accountable. It also enables self-nomination, which reduces gatekeeping, so she can put herself forward instead of waiting. As a Final SEP, it records the design as accepted and does not reflect later changes.